`text_editor_20250728` is the text editor tool type that the Claude Academy course "Building with the Claude API" assigns to Claude models whose names do not start with "claude-3". Its matching tool name is `str_replace_based_edit_tool`. Included in a Claude API request, the pair acts as a schema stub that Claude expands into the complete text editor tool specification:

```python
{
    "type": "text_editor_20250728",
    "name": "str_replace_based_edit_tool",
}
```

Names that do carry the "claude-3" prefix are given a different stub.